The backend of a furniture delivery service is written in PHP 8. Its developer asks Claude to pull street addresses out of customer messages, and keeps a hand-written description of the expected JSON next to a plain `Address` class. The two drift apart whenever someone edits one of them.

With structured outputs on the Claude API, the response follows a JSON schema, and the Anthropic PHP SDK can build that schema from the class. A schema class needs two things: it implements the interface `Anthropic\Lib\Contracts\StructuredOutputModel`, and it uses the trait `Anthropic\Lib\Concerns\StructuredOutputModelTrait`.

```php
use Anthropic\Lib\Concerns\StructuredOutputModelTrait;
use Anthropic\Lib\Contracts\StructuredOutputModel;

class Address implements StructuredOutputModel
{
    use StructuredOutputModelTrait;

    public string $street;
}
```

The SDK reads the native property types, so `$street` maps to a JSON Schema `"string"`. Because the property isn't nullable, it becomes a required field. The class is then the only definition to maintain.